A reminder that is meant to trigger when a Security posture attestation reaches its end date should not hinge on a new entry in the Activity Feed of Anthropic's Compliance API, since not all end dates produce an activity. The due date itself is available on the attestation activity when one was saved. It is expressed as a UTC day in ISO 8601 date format, in the field named `review_date`.